**Stability rules for structured outputs**

Structured outputs, which enforces a schema on Claude API responses, stays fast when its inputs hold still. Three habits follow. Keep the schemas and the tool set stable. Don't generate schemas per request, because a new or changed schema pays a one-time wait while it compiles. Leave the format alone during a conversation, because changing it midway also invalidates the prompt cache.